**Labeling the parts of a multi-step slash command**

A complex Claude Code slash command with several steps can be split into named parts, each introduced by a label comment and a comment saying what the part does. In one example the parts are validation, analysis and recommendations, and the first confirms a Git repository with ``!`git rev-parse --git-dir 2>/dev/null` ``. The later two are marked like this:

```markdown
<!-- SECTION 2: ANALYSIS -->
<!-- Analyzes the differences between branches -->

Analyzing differences between $1 and $2...
[Analysis logic...]

<!-- SECTION 3: RECOMMENDATIONS -->
<!-- Provides actionable recommendations -->
```

The command-development skill of the plugin-dev plugin calls this pattern "commented sections".